**Design note: where data ends up after Claude Desktop migrates to Claude Enterprise**

Migrating Claude Desktop from a cloud provider to Claude Enterprise places a user's work in one of two locations: the computer or the user's Claude account.

**Kept on the computer.** Migrated sessions stay local and don't sync to claude.ai. Continuing one of them does send its content to Anthropic. In organizations where Anthropic has turned on memory migration, memory and project memory are copied word for word onto the same computer. Without that, a migrated project begins without the project memory Claude kept in Claude (third-party), the app on the cloud provider, and **Notes from Cowork** in **Settings > Privacy > Import** doesn't include it.

**Sent to the account.** Five things go to the user's account: uploaded skills, added instructions, added memory, plugin marketplaces, and the tool on/off switches of local MCP servers other than desktop extensions. Claude sends standard usage data as well.

**Split between the two.** When **Chat and Cowork unified** is on for a user, Claude Desktop also moves that user's local projects to their Claude account, including projects that just migrated. Details such as the name, description, and instructions go to the account. The project's folders, files, and sessions stay on the computer.

With that setting on, Claude Desktop can also move the user's scheduled tasks in the Claude tab to run in the cloud. The move covers tasks that are on and happens in the background without asking the user. No tasks move in an organization that has the HIPAA configuration applied.